**The Humantic AI plugin for Claude says "Verified." I take that to mean Anthropic confirmed who the developer is. Correct?**

Yes, that is what the label refers to. Verified is the developer tier shown on the Humantic AI plugin's page in the Claude marketplace, and the page explains it this way: "Verified plugins come from developers whose identity Anthropic has verified." The developer in this case is Humantic AI, Inc., which makes the plugin. As worded, the tier is a statement about the identity of the developer behind this buyer intelligence plugin for sellers.